Claude Code is an agent, and that is what separates it from Copilot. Copilot autocompletes lines of code. Claude Code, Anthropic's AI coding tool, reads files, runs commands and makes edits across multiple files. When a developer asks how the two differ, the one-line reply contrasts line completion with an agent that acts on the codebase itself.